**A request reached my MCP server without `clientCapabilities` in `_meta`. Should I be lenient and fill in a default?**

Reject it. Under SEP-2575, the stateless Model Context Protocol proposal created 2025-06-18, a request that lacks any required `_meta` field is malformed. The server MUST refuse it with `INVALID_PARAMS`, and over HTTP the status is `400 Bad Request`.

Three fields are required: `io.modelcontextprotocol/protocolVersion`, `io.modelcontextprotocol/clientInfo` and `io.modelcontextprotocol/clientCapabilities`. A client that supports no optional features sends an empty capabilities object, which is valid, whereas omitting the field is not. Leaving out the optional `io.modelcontextprotocol/logLevel` doesn't trigger this error. SEP-2575 is a Final proposal kept for the record, and the current MCP specification is authoritative.